**Anthropic Terraform provider: how changes are made**

The Anthropic Terraform provider, announced in beta on Dec 3, 2026, handles Claude Platform resources as code. According to Anthropic, a change made through the provider follows "the same review, plan, and apply steps as the rest of your infrastructure." An edit to a workspace or to an agent definition is therefore reviewed, then planned, then applied, like any other infrastructure change that the team makes.